Server-side compaction on the Claude API replaces the job of manually shortening a long multi-turn conversation with an automatic summary of earlier context. It is in beta and works on Fable / Mythos 5/5.1/5.2, Opus 4.6+ and Sonnet 4.6+. Once enabled on a request, it fires by itself when input tokens reach the compaction trigger, whose default is 150K. The API then returns a `compaction` block, and the application must pass that block back on subsequent requests.